**`claude-opus-5-5-fast` in three steps**

`claude-opus-5-5-fast` runs Claude Opus 5.5 in fast mode for self-hosted Claude Managed Agents on Microsoft Foundry, at a higher price than standard.

1. Deploy the model in Microsoft Foundry under the name `claude-opus-5-5-fast`.
2. Add its ID to the server's settings file (YAML) and apply the change:

```yaml
models:
  settings:
    claude-opus-5-5-fast: {}
```

3. Set each agent's model to `claude-opus-5-5-fast`, and leave out `speed` (`Speed` in C# and Go).